**Leftover settings to revisit after restoring a backup**

*We restored our self-hosted Claude Managed Agents database and clients are working again. During prep I turned off idle cleanup and paused the scheduled deployments. Should I now flip everything back myself?*

Handle the two separately, and don't simply reverse both at once.

Idle cleanup was turned off as a prerequisite of the restore. Returning to service includes checking when it is safe to turn it back on, so make that check before you re-enable it.

For scheduled deployments that you paused, the decision belongs to the people who created them. Ask those creators to unpause the ones they still want. If you never paused any scheduled deployments, that step doesn't apply to you.